Halfway through bringing a new subsidiary into TRES Finance, an accounting manager had to stop and deal with other work. He is back now and does not remember how far he got.

The `tres-onboarding` skill in the TRES Finance plugin for Claude Code is written for such interruptions. It tells Claude to keep track of which step was last completed. When he says something like "continue onboarding" or "where were we with onboarding [entity]?", with the entity's name filled in, Claude is to pick up from the next incomplete step.

Pauses are expected especially around Steps 6-7. Step 6 exports unidentified addresses, the user labels them offline, and Step 7 imports the labeled file as contacts. If he stopped after Step 6, the next incomplete step is that import.